Reading who requested a connector in a child organization is possible with a key scoped `read:org_audit` or `read:compliance_org_data` that was created for all of a parent's linked organizations. The caller names the child by UUID or by `org_`-prefixed ID, and a value in neither form gets a 400. A 404 comes back if the target is not a child of the key's parent or lacks the Connectors API, which is a Claude Enterprise beta unavailable with HIPAA readiness enabled. The parameter carrying this value is `organization_id` on the Claude API's List Connector Request Requesters endpoint.